Sessions have stopped starting from a schedule on your self-hosted Claude Managed Agents server, although the scheduled deployment is neither paused nor archived. Its runs are where the explanation is most likely to be, so check them for an error before anything else. If they report one, the schedule keeps going and every run fails for as long as the error remains. This is how a scheduled deployment behaves in the active state, and fixing the reported error is the remedy.